**Who decides when an MCP server performs an action?**

When a user asks an AI application to plan a trip and a flight search has to run, the decision to run it comes from the model. The application then carries that call to the server, which executes the function. This division of work describes tools in the Model Context Protocol (MCP), and it is why tools are labeled model-controlled. The label does not remove people from the picture, since human oversight of these calls is something MCP stresses.